**Playing Claude FM lo-fi radio from Claude Code**

Claude FM is lo-fi radio that you can launch from a Claude Code session. What happens depends on the machine. If a browser is available, the station opens in it. If there is no browser, Claude Code prints the URL of the stream for you. In both cases the command to type is `/radio`.